**`--reference-audio` and its limits**

`--reference-audio` is the QuickDesign CLI flag for Seedance 2.0 R2V's `audio_urls[]` parameter, where R2V stands for reference-to-video. Seedance 2.0 R2V uses the supplied audio as a reference for the voice character it generates. The flag is repeatable, and the QuickDesign skill lists these constraints for it: at most 3 audio references per call, in mp3 or wav format, each between 2 and 15 seconds long, and no larger than 15MB.